**What actually is a "skill" in Claude? Is it just a saved prompt?**

It's more than a saved prompt. In Claude, a skill is a directory that holds instructions, scripts, and resources, and Claude loads it dynamically when it needs to handle a specific task. Every skill has a file named `SKILL.md`, which does two jobs: it defines when the skill should be activated, and it gives the instructions Claude follows once the skill is active. Since the skill is a whole directory, it can carry scripts and resource files alongside those written instructions.